An indie app maker asks for a small change and worries that a crowd of helpers will start up to handle it. For this one task she would like a firm limit, and she wants to see what the current setting is.

In the Abo Fles plugin from the Claude marketplace, the `/agents` command is the agent gate, a control that shows or sets how many agents a task may start.

```
/agents
```

The gate has four options. With auto, the number is sized by tier. With N, a specific number applies to this task. The other two options are off and ask again. For her small change, N is the option that fits, because it sets a count for the task at hand, while auto leaves the sizing to the tier.